Masking of API keys and tokens became the default for the Code tab transcript in Claude Desktop v1.17377.1, released on 2026-06-30. Such values were hidden from view in the transcript unless the user chose to show them. Clicking the eye icon revealed the masked API keys and tokens.